**Location of `.claude/approvals.yml`**

`.claude/approvals.yml`, the Claude Approvals policy file that says who has to approve a pull request, belongs in the root of the repository. Saving it there is not enough: it has to be merged into the default branch, since that branch is where Approvals reads policy files. The rules apply once the merge is done. The name `.claude/approvals.yaml` also works, and Approvals reads it where the `.yml` file is absent.